A fund accountant has a spreadsheet of 60 crypto wallets to load into Tres Finance and suspects several rows are incomplete. She wants every problem listed in one pass, not one failure per attempt.

The tres-wallets-upload skill, part of the TRES Finance plugin for Claude Code, handles this in Step OC-4 of its on-chain flow. It instructs Claude to run all validation checks, collect errors per row and not abort early, so a bad row 4 does not hide a bad row 52.

Three fields are required for each wallet. The `name` must be a non-empty string. The `identifier`, which holds the wallet address, must also be a non-empty string. The `parentPlatform`, the wallet's network, must be a valid value of the `ParentPlatform` enum, checked against the list fetched live from the TRES schema.